**Q: I set CLAUDE_CODE_OAUTH_TOKEN and I also have a stored login. After a 401, shouldn't Claude Code fall back to the stored login?**

It doesn't. When Claude Code authenticates with the `CLAUDE_CODE_OAUTH_TOKEN` environment variable, it keeps sending the value you set after a request fails with a 401, and it doesn't switch to a stored login's token. You can confirm that this credential is active with `/status`, which shows an `Auth token` row reading `CLAUDE_CODE_OAUTH_TOKEN`.

There are two ways to recover. Generate a fresh token with `claude setup-token` and restart Claude Code with it, or unset the variable and run `/login`. Versions before v2.1.225 behaved differently and could replace the variable's value mid-session with a stored login's short-lived access token.